**Q: Which line of `docker-compose.yaml` changes when a Claude Enterprise MCP tunnel uses a CA we created, and what runs afterward?**

First add the CA to the tunnel with an Owner. Then, in the `setup` service's command list, replace the `--register-ca` line with this one:

```yaml
      - --ca-dir=/data/own-ca
```

From the deployment directory, copy the CA's certificate and key into `data/` and run the setup component:

```bash
sudo install -d -m 0700 -o 65532 -g 65532 data/own-ca &&
  sudo install -m 0400 -o 65532 -g 65532 /path/to/ca.crt /path/to/ca.key data/own-ca/ &&
  docker compose run --rm -T setup
```

This is the "Your own CA" option, which needs no setup token. The log should end with `init completed successfully`. If it ends any other way, correct the setup error.